The CA key requirement for a Claude Enterprise MCP tunnel changes with the certificate option. With "Your own CA", the certificate authority (CA) key must be ECDSA, and it must have no passphrase. With "Your own server certificate", the CA key may be either RSA of 2,048 bits or larger, or ECDSA. In both cases an ECDSA key has to be on the named curve P-256, P-384, or P-521.